**Streaming a fallback credit retry. Which event tells me whether the credit applied?**

Read the `usage.fallback_credit` object, which reports the outcome of redeeming a fallback credit token, the token that a refused Claude request can return for a retry on another model. In a stream it shows up twice: first in `message_start`, then again in the final `message_delta`. The object describes only the response that carries it, so it says nothing about earlier attempts with the same token. Fallback credit is in beta, and the outcome object comes with `fallback-credit-2026-07-01`. The `fallback-credit-2026-06-01` beta and the two `server-side-fallback` betas give you the token fields on a refusal but not this outcome.